**Letting an agent finish its task while absorbing new input**

Halfway through a research run, the user writes "skip anything older than last year." The aim is for the agent to keep going and apply the remark without dropping its task. The right placement in the Messages API depends on the model. For Claude Sonnet 5.5 and Claude Haiku 5.5, the remark goes into the `user` message that returns tool output, as a `text` block after its final `tool_result`. For other supported models, Claude Opus 5.5 among them, wait for the next tool result and relay the remark after it as a mid-conversation system message (`role: "system"`).